**Confirming that the offline Linux package of Claude Desktop on 3P works**

Three results show that an offline install on Ubuntu went through: a version ending in `+offline`, both sandbox files present, and a Code session and a task that start in the app. A report of missing or damaged files, or a download error, means that the package needs a repair. For Claude Desktop on third-party (3P), the version comes from `dpkg-query -W claude-desktop`, and the sandbox files are listed with `ls /usr/bin/bwrap /usr/bin/socat`.